An older artifact from Claude Cowork that still opens, still works and can still be shared, yet cannot be edited in place, fits a specific category. If it was created in Cowork before August 19, 2026, it is a live artifact. That creation date is what defines the type. Such artifacts have not been removed, and users continue to find them in their **Artifacts** view.